A farm analytics company is building a history table for its irrigation-planning agent. Each row should say when the job was due, which revision of the agent was involved, and how the attempt ended.

Claude Managed Agents (beta) supplies those columns in the deployment run object, the record created each time a scheduled deployment tries to start a session. A failed one looks like this:

```json
{
  "type": "deployment_run",
  "id": "drun_01abc124",
  "deployment_id": "depl_01xyz",
  "trigger_context": { "type": "schedule", "scheduled_at": "2026-05-09T00:00:00Z" },
  "session_id": null,
  "error": {
    "type": "environment_archived_error",
    "message": "environment `env_01abc` is archived"
  },
  "agent": { "type": "agent", "id": "agent_01ghi789", "version": 3 },
  "created_at": "2026-05-09T00:00:01Z"
}
```

The `id` identifies the row and `deployment_id` ties it to its deployment. The `trigger_context` gives the scheduled time, `agent` gives the type, id and version, and `created_at` timestamps the record. The outcome comes from `session_id` and `error`.